**Is dropping the `get` prefix enough to fix my `RequestOptions` calls in Java v3?**

Only half of it. In v3 of the Anthropic Java SDK these getters were renamed, and they also return an `Optional` where v2 returned the value itself, or `null` when there was none.

On `RequestOptions`:

- `getResponseValidation()` is now `responseValidation()`
- `getTimeout()` is now `timeout()`
- `getFollowRedirects()` is now `followRedirects()`
- `getFallbackState()` is now `fallbackState()`
- `getOpenTelemetry()` is now `openTelemetry()`

`FoundryBackend` got the same treatment, with `getResource()` becoming `resource()`:

```java
// v2
String resource = backend.getResource();

// v3
Optional<String> resource = backend.resource();
```

After renaming, change the variable types as well and swap null comparisons for `isPresent()`.